**What a single results line contains**

Parsing one line of a Claude API Message Batch results file yields an object with a string under `custom_id` and a `MessageBatchResult` under `result`. The first field says which request the line belongs to, and the second says how that request was processed. The full `.jsonl` response is a sequence of such lines, so the type applies per line and not to the whole file. Its name is `MessageBatchIndividualResponse`.